# Claude Code's first-run connectivity check

Before Claude Code shows the sign-in step during first-run setup, it tests whether two hosts are reachable: `api.anthropic.com` and `platform.claude.com`. Both tests must pass. When either one fails, Claude Code prints `Unable to connect to Anthropic services` with the reason and exits. The error can include lines such as these:

```text
Unable to connect to Anthropic services
Failed to connect to api.anthropic.com: ECONNREFUSED
Connection to api.anthropic.com timed out after 10 seconds
A proxy is configured via HTTPS_PROXY. Check that it allows connections to the host above.
```

Each probe, meaning each test of one host, has a limit of 10 seconds. The probes travel through the same proxy configuration that Claude Code uses for API requests. If the probe that failed went through a proxy, the message identifies the environment variable that configured that proxy, as the `HTTPS_PROXY` line above does. That variable is the first thing to inspect: its value has to point at the right proxy, and the proxy has to allow HTTPS connections to the host in the message.

Older releases behaved differently. Before v2.1.222, the check ran over a separate proxy transport that had no timeout. Behind a proxy URL with the `https://` scheme, setup could stall on `Checking connectivity...` indefinitely and then fail, even though API requests through that same proxy succeeded.

Certain gateway sign-in configurations, built on the `forceLoginMethod` and `forceLoginGatewayUrl` settings, cause Claude Code to skip the check altogether.